A workflow that makes a long series of tool calls, or pulls bulky data only to produce a brief summary, benefits when tokens are tied to the summary and not to the data gathered along the way. The Claude API offers that cost profile when Claude composes its calls into a script: token cost follows the script's final output rather than the intermediate results. The feature to reach for is programmatic tool calling (PTC).